In a chat channel for event-planning developers, someone claims that an agent which scores and reworks its own seating charts "can always be set to keep nothing." The author of a wedding seating planner wants to know whether that is accurate before repeating it.

The claim is too broad. The scoring and reworking is the outcomes feature of Claude Managed Agents, in beta: the developer defines a target and a rubric, and the agent iterates until a grader is satisfied or the iterations run out. Outcomes are not eligible for zero data retention (ZDR). Exactly one case is excepted, namely self-hosted Managed Agents under Legacy ZDR, and both parts of that condition must hold. In any other setup, the seating planner's outcome-oriented session has no zero data retention, and its transcript remains until the developer deletes it.